**Remote Control won't turn on in Claude Code and I've got gateway variables all over the place. Is there a quick way to see which one is the culprit?**

Run `claude doctor` and read the Remote Control section, which names what is currently blocking the feature:

```bash
claude doctor
```

Remote Control pairs a live session with your claude.ai account. In an LLM gateway setup it's unavailable while `ANTHROPIC_API_KEY`, `ANTHROPIC_AUTH_TOKEN`, or an `apiKeyHelper` is active, and it's disabled while `ANTHROPIC_BASE_URL` points at a non-Anthropic host. To restore it, log in with claude.ai and unset both the gateway credential and `ANTHROPIC_BASE_URL`. With company sign-in to the gateway, it stays unavailable.